**Q: With our domain verified and SSO connected in Claude for Government, I assumed new staff would just fall into some default organization. Do I really need routing rules?**

You need at least one. Routing rules decide which organization a person lands in when they sign in, and a new person who matches no rule cannot sign in at all. Your rules therefore have to cover your users.

It doesn't take much to begin. A single rule that maps your main email domain to your main organization is enough to get started, and you can add it in the Routing step of the Claude for Government tenant setup wizard.